# Worked example: planning AI training for a school with Claude Academy

A teacher at a pK–12 school is asked to bring her colleagues up to speed on AI. She works out which Claude Academy courses suit which part of the job.

**Her own grounding.** She wants to understand the 4D framework (Delegation, Description, Discernment, Diligence) before teaching it. "AI Fluency: Framework and foundations" presents it as a way to collaborate with AI effectively, efficiently, ethically and safely, in 14 lessons, 1 quiz and 4 hours.

**Her classroom practice.** Two titles look alike. "AI Fluency for educators" (4 lessons, 1 quiz, 1.5 hours) addresses faculty, instructional designers and education leaders, and applies the framework to course design, learning materials and teaching practice. "AI Fluency for pK–12 educators" (10 lessons, 1 quiz, 3 hours), created in partnership with Teach For America, builds practical AI fluency for educators at her level. She picks the second.

**The staff workshop.** "AI Fluency for pK-12 Train the Trainer" takes 45 minutes over 4 lessons and supplies a ready-to-run workshop kit, grounded in the 4D Framework, for leading colleagues through AI fluency training.

Those three choices add up to 4 hours, 3 hours and 45 minutes, or 7 hours 45 minutes.

**Follow-ups.** Colleagues who want hands-on skill with Claude itself can take "Claude 101" (13 lessons, 1 quiz, 2.5 hours), which goes from a first conversation and effective prompting to projects, artifacts, skills and connected tools. She also notes "AI Fluency for students" (5 lessons, 1 quiz, 3 hours), which brings the same framework to learning, career planning and academic success.